**Catching security flaws before a release goes out**

A head of engineering at a logistics software company keeps learning about security holes after customers already have the code. She wants one tool that her developers and her security staff can both use earlier, while changes are still unreleased.

Checkmarx is built for that stage of work. It is an application security platform that security teams and development teams use to find vulnerabilities, decide which ones come first, and fix them before code ships. Its listing in the Claude Marketplace calls it "AI-native Application Security" powered by Claude.

Her problem has three parts, and the platform covers each of them: locating flaws, ordering them by priority, and repairing them. Because it is meant for both security and development teams, the people who spot a vulnerability and the people who change the code work from one platform ahead of release.